Can an organization that has zero data retention (ZDR) with Claude Platform ask for higher output speed and keep it? It can, subject to the restrictions on Covered Models. The faster requests travel through the usual Messages API endpoint, with only the inference being quicker, and ZDR holds at standard speed and at fast speed alike. The feature in question, fast mode, is classed as ZDR eligible.